`"display": "summarized"`, combined with `"type": "adaptive"` in the `thinking` setting of a Claude API request, provides a summary of how Claude reached a ticket's classification. The summary is read from the response's `thinking` blocks. With the Anthropic Python SDK:

```python
message = client.messages.create(
    model="claude-haiku-5-5",
    max_tokens=2048,
    thinking={"type": "adaptive", "display": "summarized"},
    messages=[{"role": "user", "content": classification_prompt}],
)
```

Claude can skip thinking on a simple ticket, so a `thinking` block is absent from some responses.